**How can I see what's happening between turns in the Go tool runner?**

*`RunToCompletion()` gives me only Claude's final response. I want to check intermediate messages and sometimes tweak what gets sent next.*

Step the runner instead of running it to the end. The Anthropic Go SDK's beta tool runner (`BetaToolRunner`), which automates the tool use loop, offers two ways to do this: `NextMessage()` advances step by step, and the `All()` iterator gives you each message in the conversation. Read each message as it arrives to inspect or validate it.

For changes to what is sent, use the runner's public `Params` field, which lets you adjust the next request. Stepping and `Params` together give you inspection and adjustment while you stay on the runner.